A publishing group uses one Compliance API key across all its imprints' Claude organizations to remove finished book projects. One delete, on a project in the new projects experience, returns a 403 `permission_error` with `organization_requires_own_api_key` in `error.details.error_code`:

```text
The project's organization has compliance settings under which only an API key created in that organization can delete this kind of project. Nothing was deleted.
```

The key's scopes (its permissions) are not the cause, so a new group-wide key with more scopes does not address it. The refusal comes from the compliance settings of the organization that holds the project, which allow only an API key created in that organization to perform the delete.

The developer should resend `DELETE /v1/compliance/apps/projects/{project_id}` with a Compliance Access Key (`sk-ant-api01-...`) that covers only the project's organization.